Rosa is organizing a study afternoon for five colleagues. Everyone has finished the `00-warmup` exercise in Anthropic's agent-sdk-workshop repository and is done with company briefings. She needs to know what they can choose next so that each person can work on something closer to their own job.

The workshop offers five main breakouts after the warmup. A breakout is an exercise where you assemble an agent by picking tool categories, picking sub-agents and editing the system prompt. The five are:

- `chief-of-staff`
- `customer-support`
- `sre-agent`
- `account-intelligence`
- `freeform`

Each participant picks one. The workshop's sign of readiness is seeing that the guided demo's `build_options()` and the breakouts' `_build_options()` are the same pattern, both building the same `ClaudeAgentOptions` shape. Rosa can check that her colleagues see this before they split up.